Permission rules in Claude Code follow the format `Tool` or `Tool(specifier)`, and the `allow`, `ask` and `deny` arrays under `permissions` all share this syntax.

| Rule | What it matches |
| :- | :- |
| `Bash` | Every Bash command |
| `Bash(npm run *)` | Commands starting with `npm run` |
| `Read(./.env)` | Reads of the `.env` file |
| `WebFetch(domain:example.com)` | Fetch requests to example.com |

A bare tool name such as `Bash` has no specifier, and the parenthesized form narrows the match.